Before merging, Hamid, a freelance web developer, likes Claude Code to look over his changes. Sometimes he wants a check of uncommitted work, sometimes of a client's pull request, and he isn't sure which command to type or why he no longer has to repeat the effort level.

Claude Code 2.1.223 made `/review` an alias of `/code-review`, so both names run the same command. It reviews the current diff or a PR, in the form `/code-review <level> <pr#>`. For a deep review in the cloud, Hamid uses `/code-review ultra`.

The same release changed what happens when the level is left out: `/code-review` with no effort level reuses the level typed last. To change it, he types a level explicitly:

```
/code-review high
```

A later bare `/code-review` then uses `high` again.